Tier 1 of the official Model Context Protocol (MCP) SDKs contains seven languages in the 2026-07-28 MCP documentation: TypeScript, Python, C#, Go, Rust, Ruby and Swift. MCP assigns tiers to its official SDKs, the libraries used to build MCP servers and clients, on the basis of feature completeness, protocol support and maintenance commitment. The other three official SDKs, for Java, PHP and Kotlin, are classified outside Tier 1.